**How would I spot an old Access Transparency event being rewritten on the Activity Feed? I thought `axt-verify events FILE` compared my file against the live feed.**

It doesn't read the feed at all. `events FILE` proves, at any later date, that the copies in your file are still committed in the transparency log (in beta) under its current checkpoint. That makes your own exports worth keeping next to your archived checkpoints.

The kept export is also your baseline. `axt-verify run` re-reads only a 7-day window by default, so for older events you re-export the same range from the Activity Feed and compare it with the copies you kept. A removed or rewritten event shows up in that comparison. The re-export can itself be verified with `events FILE`.